At a video streaming company, Amara's operations team has two complaints. Someone has to copy findings from the monitoring tools into Slack by hand, and during a live outage nobody remembers to mention Claude in the channel.

Claude Tag on-call, on the Team and Enterprise plans, addresses both. Setup at `claude.ai/oncall` offers two ways for Claude to work:

- **Watch your alerts.** Claude watches the team's monitoring tools and posts what it finds in a channel the team chooses.
- **Join incident channels.** Claude joins the incident channels the team picks and investigates alongside the team, without waiting to be tagged. A channel-name prefix, like `incident-`, has Claude join public channels that match.

A team can use either one or both. Amara uses both: the first for the hand-copying, and the second for the forgotten mentions.